**Troubleshooting: a Claude Fable 5.1 agent goes quiet during long tool runs**

*Symptom.* Users watch an agent built on Claude Fable 5.1 show nothing for minutes, or the final message describes only the last step and skips the rest of the task.

*Background.* Compared with Claude Fable 5, Claude Fable 5.1 by default writes fewer user-facing updates during long tool-calling turns. The gap widens at higher effort levels and in longer tool chains.

*Check 1: are updates reaching the client?* Between tool calls, Claude Fable 5.1 writes short notes on what it just found and what it will do next. The Claude API returns these as progress-update `thinking` blocks. Under the default `thinking.display` value, `"omitted"`, those blocks are empty, so the updates may never reach your users. Rule this out before anything else. Two settings deliver the text:

- `display: "updates"` is in beta and needs the `thinking-display-updates-2026-08-18` header. Render each non-empty `thinking` block as a status line.
- `display: "summarized"` returns the updates together with summarized reasoning.

*Check 2: does the prompt suppress narration?* Some earlier models reported often while working, and developers responded with system prompt lines like "hold all findings for the final response." Delete such lines before adding new instructions.

*Check 3: still too quiet?* For pair programming or other human-in-the-loop work, add a brief system prompt line stating when you want user-facing text and what each update should hold. A good one asks for a single line before work starts, short updates along the way, and a closing recap that stands alone and covers what was found, what was done and what comes next.